`id`, at the outermost level of a Claude Managed Agents webhook body, is assigned once per event. A delivery is a single attempt by Anthropic to POST that event to an endpoint, and one event can take several deliveries. Every retry carries the `id` unchanged, which makes it the deduplication key. With the Anthropic Python SDK in a Flask route, `event` comes from `client.beta.webhooks.unwrap()` and `seen_event_ids` is the application's record of handled events:

```python
if event.id in seen_event_ids:  # dedupe retries - id is per-event, not per-delivery
    return "", 204
seen_event_ids.add(event.id)
```